OpenTelemetry API tracing, the Claude Platform tracing form that uses a destination added through the Admin API or the Console, has delivery rules, limits and delivery errors. These are documented at `https://platform.claude.com/docs/en/manage-claude/opentelemetry/api.md`. That page is also the place for `traceparent` propagation and for workspace selection.